`workspace_role` is a field on every entry returned by the Claude API's List Workspaces For Service Account endpoint, `GET /v1/organizations/service_accounts/{service_account_id}/workspaces`. An entry represents one workspace that the service account is a member of, and `workspace_role` gives the role that the account holds in that workspace. One example value is `workspace_admin`:

```json
"workspace_role": "workspace_admin"
```